**Q: Claude Code error says `recipient: uds:/tmp/cc-socks/13605.sock`. Five sessions open. Which one is that?**

Run `/status` in each of your Claude Code sessions and read the `Peer address` row. The session whose row matches the address in the error is the one the message was meant for. Addresses like this appear in reports about cross-session messages, the messages Claude sends from one of your sessions to another on the same machine. The same row shows a session's socket path, so it is also where to look when a send to one session keeps being refused with `reply target is a symlink` and you need to inspect that path.